**I'm new to using Claude for accounting. What kinds of QuickBooks Online or Xero records can I look up with NumbersGame MCP, and what can I search on?**

The Claude marketplace listing for NumbersGame MCP names nine kinds of searchable record: invoices, bills, journal entries, purchases, deposits, customers, vendors, items and accounts. You can search them by any field that the ledger will filter on. That condition sets the limit: the searchable fields are the ones that the connected ledger, QuickBooks Online or Xero, accepts as filters, so the ledger decides how narrowly you can look for a vendor's bills or a customer's invoices.